**Q: My notes say that in Zoom RTMS, transcript messages are type 17 and chat is 18. Did I get that right?**

Yes, both numbers are correct. In Zoom RTMS, which streams media from a meeting, webinar or Video SDK session to your server over WebSockets, each kind of media data has its own message type. The Zoom plugin for Claude lists five: audio is 14, video is 15, share is 16, transcript is 17 and chat is 18. These arrive after the handshakes are complete and your client has sent Client Ready (`msg_type` 7) to the signaling socket. They are separate from the `media_type` values used in the handshake, where audio is 1 and transcript is 8.